The `WithRawResponse` prefix in the Anthropic C# SDK opens up the HTTP layer of a Claude API call. Placed before the method call, it gives access to the status code, the response headers and the raw response body. It isn't tied to one endpoint: any HTTP method call accepts it, whether the call is made on a client or on a service.

```csharp
var response = await client.WithRawResponse.Messages.Create(parameters);
```

In this line, `client` is an `AnthropicClient` and `parameters` is a `MessageCreateParams`.